With just one host, recreating the containers of a Claude Enterprise MCP tunnel leaves a period when no new request is taken. Avoiding that means running the replacement before retiring the original: two Docker Compose projects from one directory, with the older one shut down last. That sequence is the no-gap change.

Use it only if there is room under the tunnel client limit, no MCP server relies on the older project's Docker network, and the Compose file passes its restrictions. Those allow no service beyond `setup`, `mcp-proxy` and `tunnel-client`, and they forbid `name`, `networks`, `ports`, `container_name` and named volumes.